A developer of a board-game rules helper wants her review tool to say something more useful than "text missing" when a flagged chat arrives blank. She has been guessing at the cause from the message's age.

The Safety Cases API on Claude Platform states the reason itself. When a message read, meaning a request to read a flagged message, comes back with `details.content` set to `null`, the field `details.content_unavailable_reason.type` explains why. The value `not_captured` means no copy of the message was stored. The value `stored_copy_unavailable` means Anthropic can't return the stored copy. A small Python lookup turns these into labels:

```python
LABELS = {
    "not_captured": "No copy was stored",
    "stored_copy_unavailable": "Anthropic can't return the stored copy",
}
```

For either value, the next step is to investigate the message with her own logs.